**Do you want a list of invalid blocks or a hard failure?**

One edit to a `claude-opus-5-6` conversation, for instance a system prompt that first appears on request three, can end in either of two ways on the Claude API. You may get a normal response that names the discarded thinking blocks as `thinking_dropped` entries in `input_transformations`. Or the request may be rejected with a 400 saying "The block is bound to a different conversation". You choose between them: with the beta header `thinking-binding-controls-2026-08-01`, set `thinking.block_binding.prefix_mismatch_behavior` to `"drop_block"` for the list, or to `"error"` for the rejection.